**I saw "Verified" on CallMeMCP Phone, so I assume Anthropic built it. Right?**

No. CallMeMCP Phone, the Claude marketplace plugin that lets an agent call or text your phone, is made by Serdar Oztetik. "Verified" is the plugin's developer tier. The marketplace explains the tier this way: "Verified plugins come from developers whose identity Anthropic has verified." The label is therefore a statement about who the developer is and the fact that Anthropic has checked that identity. It does not name Anthropic as the author, and the listing's "Made by" line credits Serdar Oztetik.